A finance reviewer asking whose invoice will show new charges should look at the cloud provider's. Stored data, read and write activity on the bucket, and operations on encryption keys are billed there, along with network transfer where applicable. Anthropic adds no fee of its own for the feature that generates this activity, Enterprise Frontier Safeguards (EFS), which is in beta on Claude Platform.